Claude Code has a role in new-hire onboarding at Advantage Solutions, a North American provider of retail solutions for consumer packaged goods brands and retailers. According to Anthropic's case study, it is being used alongside Tenex, an AI transformation firm, to redesign the channels through which Advantage communicates with new hires. The goal of this workforce operations push is a shorter time to first shift, meaning the stretch between accepting a job and starting work.